**already_registered on our first try**

Question: Honestly confused here. Our Anthropic organization has never registered this S3 bucket before, so what is it "already registered" with?

Answer: The check points to a use outside your organization or AWS account. For Amazon S3 External Storage, the customer-owned storage in Enterprise Frontier Safeguards (beta), a `failed_checks` list holding one object with `check` set to `already_registered` has two possible meanings. Another Anthropic organization has used part of this setup, or the bucket name is in use in a different AWS account. External Storage of a deleted organization can still count as one of these uses. If your IAM roles have fixed names, such as `anthropic-efs-ingest`, the same failure on the Admin API's attach request can also mean that another organization has used your AWS account.